`env` is a Claude Code settings key that sets environment variables for every session and for the subprocesses Claude Code starts from it. Its value is an object mapping variable names to string values, it is unset by default, and any settings file may contain it. Most variables in Claude Code's environment variables reference can go there, which makes it the way to apply one to all sessions or roll it out to a team. Project and local settings can't set some variables.